**Q: Minimum arguments for `anthropic_federation_issuer`?**

Two are required: `issuer_url` and `name`. This resource of the Anthropic Terraform provider registers an external OIDC identity provider that your organization trusts.

The `issuer_url` string is the value matched against the `iss` (issuer) claim of incoming JSON Web Tokens, and it must match that claim exactly. The `name` string is a slug identifier made of lowercase letters, digits and hyphens, such as `github-actions`. No two issuers in the same organization can share a name, and an attempt to use a duplicate returns 409. The remaining arguments, `check_jti`, `deletion_protection`, `jwks` and `max_jwt_lifetime_seconds`, are all optional.